A sales enablement trainer has new hires drafting outreach emails with AI in their first week. Her company has just produced writing rules from a search of its own materials, and she asks whether someone has to hook those rules up before drafts get checked against them.

With Brand Voice, Tribe AI's plugin for Claude Cowork, the plugin's discover-brand skill describes this link as automatic. Discovery is the step in which an agent searches connected platforms for brand materials and reports what it finds. Guidelines are then generated from that report. According to the discover-brand skill, once guidelines are generated from discovery, brand voice enforcement uses them automatically.

Enforcement is the part of the plugin concerned with holding AI-generated content to the guidelines. The condition is the order of events: the guidelines have to be generated first, and enforcement picks them up from there.